The owner of a small travel agency hears that strangers can sometimes get an AI assistant to obey them instead of the business that runs it, and he wants to know how that happens before adding one to his booking site. Anthropic's guide "Zero Trust for AI Agents" names this prompt injection. It occurs when an external attacker inserts malicious instructions that cause an agent to follow the attacker's commands. The guide describes two forms. Direct injection arrives through user input, which for the agency would mean text typed to the assistant. Indirect injection arrives through external sources, such as the web pages or emails that an agent processes. An assistant that both chats with visitors and reads outside material therefore has both routes open to an attacker.